**The MCP Inspector CLI logs in fine from my terminal, even when I pipe it through `tee`, but in our pipeline it quits right away with `auth_required`. What's different?**

Interactive OAuth in the Inspector CLI needs one of two things: a TTY (an interactive terminal) on stdin or stderr, or the environment variable `MCP_AUTO_OPEN_ENABLED=true`. Your local `2>&1 | tee` run still qualifies, because redirecting stderr into a pipe leaves stdin as a TTY.

A normal CI job has no TTY on either stream and doesn't set that variable. In that case the CLI fails fast with `auth_required`, since the alternative would be waiting up to fifteen minutes for a browser callback that nobody will complete. For CI, state your intent with `--stored-auth-only`, which uses a token from the shared store and never starts a login.